Finding and fixing vulnerabilities is the work for which Anthropic offers a model to U.S. public sector security teams in AWS GovCloud (US). The teams concerned are those that are eligible and have been verified, and they reach the model through Amazon Bedrock. That model, announced as available there on November 30, 2026, is Claude Mythos 5.2.